**When the IP allowlist changed before your replace arrived**

Suppose an organization's IP allowlist is modified after you read it, and you then send a replace that would alter it. The Claude API's beta Replace IP Allowlist endpoint (`POST /v1/organizations/ip_allowlist`) saves nothing and answers `409` with `ip_allowlist_version_mismatch`. The remedy is a new read, your change applied again on top of it, and a request carrying the updated version. The value the endpoint checks is `ip_ranges_version`, copied from the read or replace your change started from.